**Q: We aren't ready to write a protocol yet. We just want to see what comparable trials and FDA guidance exist for our device. Can Anthropic's clinical trial protocol skill stop there, and what would we get?**

It can. Choose Research Only Mode in the clinical-trial-protocol-skill, which runs just the first two steps of the workflow. Step 0, Initialize Intervention, collects information about your device or drug. Step 1, Research Similar Protocols, finds similar trials, FDA guidance and published protocols. The deliverable is a comprehensive research summary, provided as a formatted .md (markdown) artifact. The protocol-writing steps, numbered 2 through 5, belong to the skill's other mode, Full Protocol Mode. After you receive the summary, the skill gives you the option to continue with full protocol generation or to exit.